**I've read plenty of AI-written research that refuses to commit to anything. Am I right that the S&P Global earnings preview skill actually tells Claude to take a side?**

Yes. For the executive thesis on page 1, the `earnings-preview-single` skill tells Claude: "Keep it direct and opinionated — take a view, don't hedge everything". The thesis runs to 2-3 short paragraphs at most, with bullet points. It states in 1-2 sentences what to expect from the print, meaning the upcoming earnings release. Then 4-6 bullets cover the report's own earnings-per-share (EPS) estimate versus consensus, guidance expectations, key metrics to watch, what would move the stock, and the key debates.